An agent whose model has no geography pin can still start a Claude Managed Agents session (beta) served by US inference. With the Python SDK, send a complete replacement model object: repeat the `id`, because nothing is merged from the agent, and add the geo value `"us"`. The response confirms the pin at `session.agent.model.inference_geo`.

```python
session = client.beta.sessions.create(
    agent={"type": "agent_with_overrides", "id": agent.id,
           "model": {"id": "claude-opus-5-6", "inference_geo": "us"}},
    environment_id=environment.id,
)
print(f"Inference geo: {session.agent.model.inference_geo}")
```